**Registered marketplace blocked at load in Claude Code. How do I tell allowlist from blocklist?**

Read the guidance line that comes with the error in the **Errors** tab of `/plugin`. Its wording differs by policy type.

If the cause is the allowlist, meaning the `strictKnownMarketplaces` managed setting doesn't include the marketplace, the guidance line shows the allowed sources, or it says `Contact your administrator to configure allowed marketplace sources`.

If the cause is the blocklist, meaning the `blockedMarketplaces` managed setting names the marketplace, the line reads `This marketplace source is explicitly blocked by your administrator`.

In both cases Claude Code didn't load one or more of that marketplace's plugins. The distinction tells you what to request: inclusion in the allowlist, or removal from the blocklist.